Price alone is not enough for Priya, a freelance sound engineer booking three nights near a festival. Before paying, she wants to see what a place looks like, how it is rated and what it offers, and she doesn't want to search for the hotel all over again once she has chosen.

According to its listing in the Claude marketplace, the Super.com integration for Claude returns results that include hotel ratings, amenities, photos and a direct booking link. The stated purpose is to let users compare options and then book on Super.com. Priya can ask Claude for hotels in the festival's city and weigh them by rating, amenities and photos. When one suits her, she follows its direct booking link. The comparison happens inside Claude, and the booking is made on Super.com.